To get a resume for a particular person out of the Claude Agent SDK's Resume Generator demo, that person's name is supplied on the command line. Dependencies are installed beforehand, and the name then follows the start command in quotation marks. For this demo in anthropics/claude-agent-sdk-demos, the installation step is `npm install` and the launch step is `npm start`:

```bash
npm install
npm start "Person Name"
```